**Claude Tag network requirements**

The network requirements for Claude Tag describe what an organization's services must allowlist, meaning explicitly permit, so that Claude can reach them. Claude Tag is Claude working in a team's Slack channels, available on Team and Enterprise plans on Anthropic's first-party service. After setup, admins give Claude access to other tools such as an issue tracker or data warehouse, and the network requirements cover what has to be allowed on the side of those services for Claude to get through.